An IT administrator at an advisory firm keeps an inventory of every action that outside software makes available to Claude. An advisor has asked to use Flourish client data in Claude, so the administrator needs the exact names to record.

The Flourish MCP Server, found under Flourish Financial in the Claude marketplace, exposes nine tools:

```
flourish_get_me
flourish_get_pending_invitations
flourish_get_rates
flourish_get_user
flourish_invite_user
flourish_list_users
flourish_search_users_by_email
flourish_search_users_by_id
flourish_search_users_by_name
```

All nine names begin with `flourish_`. Four continue with `get`, three with `search_users_by`, one with `invite` and one with `list`. The listing gives the tools by name only, so the administrator can enter these nine identifiers in the inventory as written and describe the server as a way for financial advisors to access and analyze Flourish client data from Claude.